A 6% accuracy gain within an internal eval set, paid for with 32% more tokens and 72% higher latency: members of Anthropic's Data Science and Data Engineering team published these figures on June 3, 2026, in "How Anthropic enables self-service data analytics with Claude." The numbers describe the effect of using a Claude skill to aggressively challenge every underlying assumption behind a candidate final answer to an analytics question. The team calls this technique adversarial review.